**Will retrying fix turns that fail after a retirement?**

*A user's week-old session is throwing `session.error`. I've already moved the agent to a supported model, so I added retries and expect it to recover.*

If the event's type is `model_request_failed_error` and the session's model has been retired, retries won't help. In Claude Managed Agents (beta), an existing session can't change its model, so updating the agent has no effect on it. Each new turn in that session fails the same way.

Create a new session with the updated agent and continue the user's work there. If you pin an agent version when creating sessions, pin the new one, because a version that still has the retired model returns a 400 error at session creation. Ideally, move long-lived sessions before the retirement date on the Model deprecations page.